Driving between sites, an HVAC owner dictates notes into her phone. She changes a count mid-sentence, and road noise swallows one of the numbers.

The proposal-builder skill in Anthropic's Small Business plugin has rules for both problems in voice memos. It tells Claude to treat interruptions and self-corrections as real. If the owner says "call it four units — no, five, there's one on the back roof," the answer is five. The back roof also deserves a note, because the owner nearly missed it.

Where the audio is unclear on a number, Claude is told not to guess. It flags the spot with its timestamp so that the owner can confirm the figure before the proposal is sent:

```
couldn't make out the tonnage at 0:47 — confirm before this goes out.
```